A 401 or a signature error in a Zoom Meeting SDK Web integration has three suspects: the claims in the signature that the backend generates, time skew, and a mismatch in the app credentials, which are the Meeting SDK Client ID and Secret. This diagnosis is the opening branch of the Fast Decision Tree, step 7 of the Meeting SDK Web 5-Minute Preflight Runbook in the partner-built Zoom plugin for Claude.